At a software vendor, an engineer built a Zoom data sync and tested it against the company's own small account. Next week it goes live for a customer with a very large Zoom account, and she wonders whether the code that fetches lists needs another look.

It does, going by the REST API troubleshooting guide (`common-issues.md`) in the Zoom plugin from Anthropic's knowledge-work-plugins repository. Under pagination, meaning the splitting of long lists across multiple responses, the guide says: "For large accounts, always code defensively for partial results."

A partial result is a response holding only some of the data. Her sync should not treat whatever comes back as the complete list. The same guide notes that some Zoom endpoints use `next_page_token` while others use `page_number` and `page_size`, so her defensive handling has to follow whichever style each endpoint uses.